**What exactly unblocks the remaining EFS work?**

*Honestly a bit confused. The terms are done in the portal, and our account team has been asked for the next steps. My manager counts the accepted terms as the green light. We're on Claude Models on Google Cloud (Anthropic managed). Who's right?*

The accepted terms aren't the green light. For Enterprise Frontier Safeguards (EFS), acceptance in the Verification Portal is only the first step. What unblocks the rest is a confirmation from your Anthropic account team that your organization can offer EFS to your customers. Until the team says so, leave the remaining setup steps unstarted, even if you already have them in hand. A company on Claude Platform on AWS waits for that same confirmation.